One assertion keeps failing in a test suite at a parcel locker startup. It compares the key that was sent for Claude's Slack access with the key in the reply, and the reply has none.

That is by design. Creating a Claude Tag Bundle credential through the Claude Tag API (beta, Claude Enterprise organizations only) returns a `bundle_credential` object without the secret:

```json
{
  "type": "bundle_credential",
  "id": "apc_01SvpyRQK3nN6eH9uhRA7n1q",
  "bundle_id": "capp_011CZkZjLP1cWxj5EtMmdgbq",
  "display_name": "Billing API",
  "allowed_hosts": ["billing.example.com"],
  "path_prefixes": [],
  "auth": {
    "type": "bearer",
    "headers": [{ "name": "Authorization" }]
  },
  "read_only": false,
  "last_used_at": null,
  "created_at": "2026-12-10T09:30:12Z",
  "updated_at": "2026-12-10T09:30:12Z"
}
```

For a `bearer` credential, `auth` shows the type and the header names but no header values. The test can check `allowed_hosts` and those names instead. The code should keep the `apc_` ID, because later requests need it.